**A dash under Users (30d) means nobody uses the plugin, right?**

*Several plugins on our Inventory tab show a dash in that column, so I was about to delete them as dead weight.*

Hold off, because the dash doesn't mean zero. On the **Inventory** tab of **Plugins & skills** (or the **Plugins** page) in **Organization settings** for a Claude Team or Enterprise organization, **Users (30d)** is the number of distinct people in your organization who used a plugin or skill in the last 30 days. A dash tells you that there's no data for that item. It doesn't show that nobody used the item, so it isn't evidence that those plugins are idle.